**We have access to a handful of APIs that could all feed the same business report, and honestly I don't know how to pick between them. Can the API Connections plugin from Automations.app help?**

It includes a skill for that choice, called `api-connector-selection`. The Claude marketplace listing for API Connections - Automations.app says this skill compares authorized APIs for a business reporting use case and builds a connector decision matrix, which is a side-by-side comparison of the candidates against a set of criteria. The matrix covers five criteria: access, resources, freshness, quotas and data-sharing rights. The comparison is described as applying to APIs you are authorized to use.